**Letting a deployment report back after the conversation was compacted**

Suppose a deploy tool is in progress when token-threshold compaction fires on the Claude Messages API. Its outcome can still be delivered afterward, summary or no summary, provided the earlier messages remain in the request. Dropping them makes the request with that later result fail with a 400 error, and they need to stay even once the deploy has ended. The test under async tools is simple: find the call's latest result before the `compaction` block and see if it has `status: "running"`.